# Self-test: true or false on turning off Claude's thinking

These statements concern the Messages API setting `thinking.type`, whose values `disabled` and `between_tools` make a supporting model answer with no up-front reasoning.

**1. Claude Opus 4.7 can run with thinking off on Microsoft Foundry (hosted on Azure).**
False. The Azure-hosted list has Claude Opus 4.8, Claude Sonnet 5 and Claude Haiku 4.5, plus three models restricted to `high` effort or lower: Claude Opus 5 and Claude Haiku 5.5 with `disabled`, and Claude Sonnet 5.5 with `between_tools`.

**2. Claude Opus 4.7 can run with thinking off on Amazon Bedrock.**
True. Amazon Bedrock, which is listed separately from bedrock-runtime, covers Claude Opus 4.8, Claude Opus 4.7, Claude Sonnet 5 and Claude Haiku 4.5. It also covers Claude Opus 5 and Claude Haiku 5.5 (`disabled`) and Claude Sonnet 5.5 (`between_tools`), each at `high` effort or lower.

**3. On a model with the effort ceiling, effort can be adjusted later in the same conversation.**
False. Several models turn off thinking only at `high` effort or lower, and on those models effort stays fixed through the conversation.

**4. Thinking block clearing is harmlessly ignored when thinking is off.**
False. The combination returns a 400 error, as does sending the `block_binding` field of preserved thinking.

**5. Because turning off thinking is HIPAA eligible, thinking titles are too.**
False. The first half holds, but thinking titles fall outside HIPAA eligibility. When the organization is HIPAA-enabled, a request carrying the `thinking-display-titles-2026-12-01` beta header gets a 400 error.